Two students pairing on a class project both want to talk their prompts into Claude Code, and neither finds a terminal listed under macOS System Settings → Privacy & Security → Microphone. One uses the built-in Terminal and the other uses iTerm2. They know the reset command, `tccutil reset Microphone <bundle-id>`, but not what replaces the placeholder.

The bundle ID is the identifier of the terminal app whose permission is being reset. It is `com.apple.Terminal` for the built-in Terminal and `com.googlecode.iterm2` for iTerm2:

```
# built-in Terminal
tccutil reset Microphone com.apple.Terminal

# iTerm2
tccutil reset Microphone com.googlecode.iterm2
```

Each student runs only the line for their own app. To finish setting up Claude Code voice dictation, each then quits the terminal with Cmd+Q, reopens it, starts Claude Code, runs `/voice`, and allows the microphone when macOS prompts.